**Procurement is asking why there's no Anthropic invoice for the Claude traffic we send through `AnthropicVertex`. Where does the bill come from, and where are the prices?**

`AnthropicVertex` is the SDK client for Claude Models on Google Cloud (Google managed), and Google Cloud invoices you for that offering. Prices appear on Google Cloud's Generative AI pricing page. They also depend on the endpoint type you choose: global, multi-region, or regional.

Google Cloud is responsible for two other areas as well. It manages rate limits and quotas, and its "Quotas for Anthropic Claude models" page explains how to request an increase. It also governs data handling for this offering.